Sharing a single credential across several Slack places takes planning in Claude Tag, since a bundle can't pick up a credential created elsewhere. One setup is a bundle containing only that connector, with every workspace or channel that needs it listed under the bundle's **Where it applies**. The other goes live everywhere at once when it is the service's first credential, which means trimming its places under **Assign access** immediately after the save. That second setup is adding the connector on the **Claude's connectors** tab.